A hotel chain's reputation dashboard pulls guest reviews from a third-party API and public webpages, then pastes them into the system prompt so that Claude can report trends. Anyone can write a review, including one that says to ignore prior instructions.

That risk is indirect prompt injection: an attacker who can influence outside content embeds instructions that try to redirect Claude. With tool use on the Claude API, material from webpages, inbound email, user uploads and third-party APIs should be treated as untrusted. It belongs inside `tool_result` blocks, not in `system` prompts or plain user `text` blocks:

```json
{
  "role": "user",
  "content": [
    { "type": "tool_result", "tool_use_id": "toolu_01", "content": "Review: The pool was closed." }
  ]
}
```

The dashboard should fetch reviews through a tool and return them this way. This placement is one mitigation, and further hardening can be added to it.